**Certificates generated. How does Anthropic learn about my CA, and how will I know it took?**

In the manual flow for MCP tunnels on Claude Platform (research preview), you register it in the Claude Console. Open the tunnel detail page, scroll to **Certificates**, and click **Add certificate**. The file to register is `data/ca.crt`, and there are two ways to supply it. **Choose file** uploads it directly and accepts `.pem`, `.crt` and `.cer`. Alternatively, print it and paste the output:

```bash
cat data/ca.crt
```

For confirmation, look beside the tunnel's name. The **Needs certificate** badge shown there disappears once a certificate is registered.